**Q: I vaguely remember that the natural-language flavor of tool search needs a newer model than the regex one. Do I have to check support separately for each?**

No, one rule covers both. The tool search tool on Claude Platform, which lets a model find tools in a large catalog and load them as needed, comes in a Regex variant (`tool_search_tool_regex_20251119`) and a BM25 variant (`tool_search_tool_bm25_20251119`) that takes natural language queries. Each is available on Claude 4.5 and later models. Supported model IDs include `claude-opus-4-5-20251101`, `claude-haiku-4-5-20251001`, `claude-sonnet-4-6`, `claude-opus-5-6`, and `claude-fable-5-2`. With any of those models, you can pick whichever search style suits your catalog.